Having clicked **No** on a question about end users, the founder of a sports-recap writer for amateur leagues wonders whether anything was created and where to find the value his code needs.

He was creating a workspace in the Claude Console with Enterprise Frontier Safeguards (EFS) selected. His company holds the key and bucket, and its application had no approved user profile. In that situation on Claude Platform, answering **No** with EFS selected creates or selects the user profile that covers the whole application, and the profile is marked as non-promptable.

Two things are left for him at this stage. He copies the profile's ID from the Console's **User profiles** page, and he waits for Anthropic's approval. His Anthropic account team handles follow-up on the approval. Without an account team, he would contact the Anthropic sales team at https://claude.com/contact-sales.